Adoption that began at a high level and then kept rising steadily is the pattern Anthropic reported for Claude on one sales outreach platform where users select their own model. The starting point was April, the month in which Claude was added. The platform was Clay, which serves RevOps and growth teams, and the account comes from Anthropic's Clay case study.